**What does "in-line elicitation" look like in MCP tool code?**

*People call one style legacy. How do I recognize it?*

Look for an `await` on the client's answer in the middle of the tool. Elicitation is an MCP server asking the client for more information, and SEP-2322 (the Model Context Protocol's Multi Round-Trip Requests proposal, created 2026-02-03) sketches the older pattern in Python-style code:

```python
def my_tool():
  do_work()
  await elicit_more_info()
  do_more_work()
  return tool_result
```

One process does some work, waits for the answer, finishes, and returns the tool result on the original SSE stream. This works only for single-process servers or servers with sticky request routing. Under the proposal, SDKs may keep supporting the pattern but should mark it as legacy/deprecated.